Pausing a Claude tool loop in Ruby after one turn, adding a user message, raising the token limit and then letting it finish takes four calls on the beta tool runner. You create that runner with `client.beta.messages.tool_runner(model:, max_tokens:, max_iterations:, tools:, messages:)`. The single step is `next_message`, which appends the assistant message and tool result to `runner.params[:messages]` before handing control back. Pass new messages to `feed_messages` as separate arguments, because it takes a splat and not an array.

```ruby
message = runner.next_message
runner.feed_messages({role: "user", content: "Also check Boston."})
runner.params.update(max_tokens: 2048)  # in-place change
runner.run_until_finished
```